# Timeline for Admins: Teams Write Tools on Claude Team and Enterprise Plans

Claude's Microsoft 365 connector includes Teams write tools, which let Claude send Teams messages from a work or school account. On Team and Enterprise plans, an admin can set each of these tools separately. Three dates determine how they behave.

**September 2026.** The Teams write tools launched. If your organization had added the connector before then, the tools may be blocked by default until an admin turns them on.

**November 9, 2026.** The baseline in chat and Cowork is that Claude asks the user to confirm every time before sending a chat message or posting or replying in a channel. This date defines two exceptions to it:

1. The admin set the Teams tool for that action to Always allow *on or after* November 9, 2026.
2. The organization added the connector for the first time *after* November 9, 2026.

Where either holds, Claude still asks by default, but the user can choose Always allow for the tool if the admin allows it. A user who chose Always allow for that tool in the past may find that the earlier choice takes effect right away, so Claude can stop asking.

**December 9, 2026.** From this date on, users can choose Always allow for any of these tools that their admin sets to Always allow.

**HIPAA.** In organizations that have enabled HIPAA, the November and December exceptions don't apply.